The **Add** menu on a member's plugins page, at claude.ai/customize/plugins/yours, lets members of a Claude Team or Enterprise organization bring in plugins of their own. It offers four routes: a marketplace by URL, an uploaded file, **Create a plugin**, and **Create with Claude**. These options are governed by the organization setting that lets members create skills, so they disappear from the menu when that setting is off.